The CMS Coverage integration, which searches Medicare Part B coverage policies, installs in Claude Code as a plugin. First add the marketplace, then install the plugin:

```
/plugin marketplace add anthropics/healthcare
/plugin install cms-coverage@healthcare
```

Restart Claude Code after the install. Then verify that the server is connected by running:

```
/mcp
```